`group_by` decides which totals a Usage and Cost Analytics API cost request returns. Grouping by project and by project tag (a label on a claude.ai project) is in beta for Claude Enterprise organizations with access to project tags. In the Python SDK, a request grouped both ways for the tag key `cost_code` includes:

```python
group_by=["claude_project_id", "tags.claude_project[cost_code]"],
```

Removing `claude_project_id` yields one total for each tag value. Removing `tags.claude_project[cost_code]` yields one total for each project. A project or project tag filter limits the rows to a single project or code.